**Q: I assumed deleting a skill version on the Claude API gives back an empty body, like a lot of REST deletes. Is there anything to parse?**

There is a body. The Claude API's Delete Skill Version endpoint (`DELETE /v1/skills/{skill_id}/versions/{version}`) returns a `DeletedSkillVersion` object with three fields: `type`, `skill_version_id` and `id`. A successful call responds with HTTP 200 and JSON shaped like this:

```json
{
  "id": "id",
  "skill_version_id": "skill_version_id",
  "type": "skill_version_deleted"
}
```

The `type` field names the kind of deleted object, and `skill_version_id` gives the ID of the version that was deleted. The `id` field repeats that same value but is deprecated, so read `skill_version_id` in your parsing code.